# Hooking web fetches without managed settings

When your hooks live outside managed settings and you want to act around web fetching in Claude Code, attach them to tool events with the matcher `WebFetch`. A `PreToolUse` hook covers the moment before, and a `PostToolUse` hook covers the moment after. The subagent events won't serve here, because for the built-in `web-fetch` subagent Claude Code ignores `SubagentStart` and `SubagentStop` hooks unless they are defined in managed settings.

```json
{
  "hooks": {
    "PostToolUse": [
      {
        "matcher": "WebFetch",
        "hooks": [
          { "type": "command", "command": "/path/to/script.sh" }
        ]
      }
    ]
  }
}
```